**Q: We've been cleaning up data with Claude for Manufacturing. I said, "Yes, strip the Rev 2 suffix. And assume the same for everything else." What actually gets changed?**

The plugin's `approval-gates.md` treats this as a blanket yes. The skill applies every class of fix that you have already been shown in this conversation with its rule, its count and its example rows, because you have read each of those. A class you have not yet seen is presented and asked about first. Classes with no automatic fix, namely duplicates, orphans and one-sided records, are never applied by any yes. The reply lists each applied class with its count and tells you the verbatim values are kept, so the change can be undone.